**Q: I'm new to browser automation with Claude. Besides declaring the toolset, what else eats tokens while the agent is clicking around?**

Tool results do. Screenshots and zoom images that come back in tool results are billed as image input, on top of the toolset definition overhead. That holds for both the browser use tool and the computer use tool.

Text costs tokens as well. With browser use, text results returned to Claude, such as accessibility trees, page text, and console or network entries, consume tokens. With computer use, tool execution results returned to Claude do the same. The roughly 6,600 input tokens for `browser_toolset_20260801` or 4,500 for `computer_toolset_20260801` (default members) cover only the member definitions and the tool use system prompt.